The `tags` field of a `BetaProjectTags` object maps tag keys to one project's values. Each name in the map is the `key` of a tag key, and the string beside it is what the project has set for that key. In the example below, `foo` is the key and `string` is the value. The object comes from Get Project Tags in the Claude Admin API, in beta for eligible Claude Enterprise organizations.

```json
{"tags": {"foo": "string"}}
```